**OSC 133 markers in Claude Code**

OSC 133 shell-integration markers are emitted by Claude Code at turn boundaries. They let a terminal's jump-to-previous-prompt key move between turns, so a screen reader user doesn't have to read through the whole transcript. The key depends on the terminal:

* iTerm2: Cmd+Shift+Up
* VS Code terminal: Ctrl+Up on Windows, Cmd+Up on macOS
* Windows Terminal: no default key; bind the `scrollToMark` action in its settings
* Kitty and Ghostty: see the terminal's own documentation

macOS Terminal and WezTerm are exceptions where the jump doesn't work.